Does a pipeline that sends search-enabled Claude requests in bulk need a backoff loop for searches that get slowed down? For requests that the batch worker throttles, the answer is no. Retrying them is the batch's job, and it happens without developer code. The throttling in question is the per-organization limit that the Message Batches API places on the `web_search` server tool. What the developer may notice instead is a longer completion time on very large web-search batches.